Every record stored in Pinecone by the Claude Cookbook's February 2024 Python notebook on retrieval-augmented generation with Claude has three parts. One is a unique ID built as `f"description_{idx}"`, another is the embedding vector, and the last is a metadata dictionary `{"description": description}` holding the original product text. The three per-batch lists (`ids_batch`, `embeds`, `metadata_batch`) are combined with `zip` and sent to the index through its `upsert` method:

```python
to_upsert = list(zip(ids_batch, embeds, metadata_batch, strict=False))
index.upsert(vectors=to_upsert)
```